**Blameless Review: Rounds Spent Chasing a Grading Error**

*An illustrative scenario for teams that use `/claude-api hillclimb` to improve a Claude-powered app against a fixed eval.*

**What happened.** A team tuning an invoice-extraction app confirmed that its eval command ran and printed a score, then began editing prompts. The same low-scoring cases resisted every round. When an engineer finally opened them, some had incorrect expected values, and several zeros came from harness failures and not from the grader.

**Root cause.** The team treated a runnable eval as a trustworthy one and skipped the checks that must pass before round 1. A climb on a broken measurement is worse than no climb: it can end with an "improved" artifact, a declared victory and nothing real to ship.

**What should have happened before round 1:**

1. Pick a handful of the lowest-scoring baseline cases. For each, read the model's actual output, the judge's reasoning and the expected value, and ask whether the judge was fair and the ground truth correct. A wrong rubric or wrong expected value sends each round after a fix for what is really a measurement error.
2. Correct any faulty rubric or ground truth and re-grade the baseline in place. Only the judge runs again, on the stored transcripts; no new model run is required.
3. Go through all zero-scoring baseline cases, not a sample of them. Label each as a harness error or a grader verdict, using the per-case error field or the errors sidecar, whichever the runner uses to record failures.
4. Exclude the harness-error cases from the scored denominator.